An engineer at a retail chain is writing error handling for a tool that manages the company's integrations. Several different failures come back with the same HTTP status, and she needs a reliable way to tell them apart.

The beta Connectors API on the Claude Platform defines four error codes, and all four are returned with HTTP status 400. Each has a details object that carries the matching `error_code`:

- `connector_previously_removed` uses `BetaConnectorPreviouslyRemovedErrorDetails`.
- `connector_requires_setup` uses `BetaConnectorRequiresSetupErrorDetails`.
- `connector_unavailable` uses `BetaConnectorUnavailableErrorDetails`.
- `too_many_connectors` uses `BetaTooManyConnectorsErrorDetails`.

Since the status is identical, her code has to branch on `error_code`. The cases call for different responses. The first two need an owner acting in claude.ai, the third means the connector cannot be enabled through the API or in claude.ai, and the fourth is a listing failure that retrying will not fix.